**If conditions like cystic fibrosis are rare, surely genetic disorders only touch a tiny sliver of Australians?**

Taken one at a time they are rare, but together they are not. Professor Daniel MacArthur of the Centre for Population Genomics, a joint initiative of the Garvan Institute and the Murdoch Children's Research Institute, told Anthropic that genetic disorders collectively affect about one in every 17 Australians. His examples were muscular dystrophy and cystic fibrosis. Each such disease, he explained, is caused by just one or two genetic changes somewhere in a person's genome. Genetic diagnosis is the process of finding those one or two changes among the millions of DNA differences that every person's genome contains.